**Spaces around `+` in Claude Code key strings**

*My binding in Claude Code is written `ctrl+ k` and it never triggers. Whitespace shouldn't matter, should it?*

In key strings it does, because a space is what separates the keystrokes of a chord, a sequence pressed one after another such as `ctrl+k ctrl+s`. Claude Code therefore parses `ctrl+ k` as a two-step chord: first `ctrl+`, then `k`. No keypress can match `ctrl+` by itself, so the binding has no way to fire.

Delete the space in `~/.claude/keybindings.json` so the string reads `ctrl+k`. Claude Code's validation also catches a space next to `+` and writes a warning to the debug log, whose details appear when you start it with `--debug`.